**Could someone show me a curl command for archiving an MCP tunnel cert via the Admin API? I can't work out what JSON body it wants.**

No JSON body is needed. The call to the Claude Admin API's Archive Tunnel Certificate endpoint is an empty POST, with `Content-Length: 0`, and both IDs go in the URL:

```bash
curl https://api.anthropic.com/v1/organizations/tunnels/$TUNNEL_ID/certificates/$CERTIFICATE_ID/archive \
    -X POST \
    -H 'Content-Length: 0' \
    -H 'anthropic-version: 2026-10-21' \
    -H 'anthropic-beta: mcp-tunnels-2026-05-19' \
    -H "Authorization: Bearer $ANTHROPIC_API_KEY"
```

Set `TUNNEL_ID` to the Tunnel's ID and `CERTIFICATE_ID` to the Tunnel Certificate's ID. This beta endpoint is deprecated and works for existing integrations only during the migration window; new integrations should use `/v1/tunnels` on the Claude API.